# Questions about Auto mode test results on a Claude Desktop LLM gateway

These answers concern `cli_api_auto_mode_server_check` lines in Claude Desktop's diagnostic report, which track the model provider's review of Claude's Auto mode actions. The provider's decision on each action is a verdict.

**Why did my test produce no line at all?**
The session recorded nothing about the review. Verify that its permission mode was **Auto**, then update Claude Desktop.

**Which `no_verdict` reasons call for simply retrying?**
Reasons starting with `server_unavailable_`, except `server_unavailable_disabled`, mean the provider couldn't run the review that time. Test again later, and give the report to your Anthropic representative if the line persists.

**How does `server_unavailable_disabled` differ?**
It means the provider has turned the review off. Its remedy matches that of `server_unsupported`, which appears when the provider doesn't run the review for the model or key in use. Move to a provider and model that run it. As a stopgap, you can turn off **Server-side Auto mode checks**, but only before Claude Code's built-in safety check ends on February 16, 2027, at 10 AM Pacific Time.

**Which reason means the session can't read the provider's result?**
With `server_unrecognized_result`, the session can't read `safeguard_results`, the response field holding the verdicts, and actions that need a review don't run. If the built-in check hasn't ended, turn off **Server-side Auto mode checks** for now. Next, compare what the gateway returned to the client with the pass-through requirements, which include leaving `safeguard_results` and the `tool_use` IDs unchanged.

**What if a line is unlisted, or the fix fails?**
Share the diagnostic report with your Anthropic representative.